Oral history interviews run long, so a transcription review assistant lets the Claude API condense the chat. One reply arrives with an unfamiliar structure, and the developer is unsure what to send on the next turn.

The reply can go back as it came. In Anthropic's November 9, 2026 test on Claude Opus 5.5 and Claude Fable 5.2, compaction at a token threshold had a trigger of 50,000 tokens. A first request of about 55,700 tokens passed it, and the reply held a compaction block followed by a thinking block. The next request returned that reply unchanged with one new user turn, and it succeeded with `prefix_mismatch_behavior` set to `"error"`.

The setup was the Messages API with adaptive thinking, `high` effort, no caching, one tool, and `tool_choice` set to `none`. Adding a tool or rewording the system prompt on that follow-up request produced a 400 error instead.